**Q: My client has both an answer due and an eviction court date. I figured the legal-clinic intake skill would bundle both into a single command so I only paste once. Does it?**

It does not. The `/legal-clinic:client-intake` skill in Anthropic's claude-for-legal legal-clinic plugin emits one `/legal-clinic:deadlines --add` block for each deadline that the intake surfaces, and its rule is explicit: "One block per deadline surfaced. Do not combine." Each block routes through the pre-add duplicate check of the plugin's deadlines skill. For a client with an answer due and an eviction court date, the intake summary's Deadlines to log section holds two separate fenced code blocks, and you copy each one.